**Why 20000 appears in non-streaming Python requests to Claude**

A developer who wants a very long answer from Claude in one non-streaming Python call might set the output cap to 20000. The number sits just below a threshold of roughly 21k. Past that point, the Anthropic Python SDK requires the request to be streamed, which is done with `client.messages.stream`. The parameter that this rule applies to is `max_tokens`, so staying non-streaming means choosing a value like `max_tokens=20000`.